**Q: What exactly am I granting when I add an entry to the host list of a restricted agent environment, and what's the field called in Java or Go?**

In a Claude Managed Agents (beta) cloud environment with `limited` networking, the field is `allowed_hosts`. Java and PHP spell it `allowedHosts`, and C# and Go spell it `AllowedHosts`. Each host you list becomes open to code in the sandbox for any request. Go's module services are the exception to that rule.

Because an entry is that broad, the list should hold only the hosts the agent needs. Count the host of each MCP server you operate or trust among them: with `allow_mcp_servers` off, which is the default, session creation is rejected when an MCP server's host isn't listed.